Portfolio analytics, key rate duration, cashflow analysis and scenario testing are the four topics collected in the `fixed-income-portfolio` skill. When a user wants a fixed income portfolio reviewed with pricing, cashflows and scenario analysis based on LSEG financial data and analytics, the command to run is `/review-fi-portfolio`. Both the skill and the command are part of the LSEG Financial Analytics Plugin.